**Code review: egress allowlist for Claude Code self-hosted runners**

Context: this change sets the allowed destinations for runners and session containers in a self-hosted environment, the Claude Code feature (public beta on Team and Enterprise plans) that runs cloud sessions inside our network. We have no self-hosted Agent Proxy. Proposed list:

```text
api.anthropic.com:443
github.com:443
statsig.anthropic.com
*.sentry.io
claude.ai
platform.claude.com
mcp-proxy.anthropic.com
http-intake.logs.us5.datadoghq.com:443
browser-intake-us5-datadoghq.com:443
```

**Lines 3–6: remove.** These four names look copied from an older enterprise network checklist. The runner doesn't contact them. Feature flags arrive from `api.anthropic.com`, which is already on line 1, and the runner identifies itself with the environment secret instead of an interactive OAuth sign-in.

**Line 7: remove.** The author's comment says this is for our claude.ai connectors, but self-hosted sessions never use `mcp-proxy.anthropic.com`. When connector delivery is enabled for an organization, its claude.ai connectors reach sessions by way of `api.anthropic.com`.

**Line 8: justify or remove.** This host receives Anthropic operational metrics, and only when `CLAUDE_CODE_BYOC_ENABLE_DATADOG=1` is set. Self-hosted environments leave that off by default, and our deployment doesn't set it.

**Line 9: depends on a decision.** Anthropic error-report uploads go here, and they are sent only when error reporting is enabled for the session's account. Either `DISABLE_ERROR_REPORTING=1` or `DISABLE_TELEMETRY=1` suppresses them. If we set one of those, the line has no purpose; if we want the reports sent, keep it.

Please resubmit with lines 3–8 deleted and a note on which way line 9 went.